To keep a wall display of top Claude spenders current, an operations lead at a software consultancy polls for costs every five minutes. For hours the figures sit still, and then they jump.

That pattern follows the refresh schedule of the legacy per-user cost report, `GET /v1/organizations/analytics/user_cost_report`, which Claude Enterprise organizations call with a `read:analytics` API key. The data behind it is typically refreshed every 4 hours, so polling every five minutes mostly rereads the same export.

He can poll far less often and compare `data_refreshed_at`, the timestamp of the export that served each response, with the previous value to see whether new data has arrived. Printing that timestamp on the display also tells viewers how current the ranking is, since anything later is incomplete. Four hours is typical, not guaranteed. For a new integration, he should use `GET /v1/organizations/analytics/cost` in the Usage and Cost Analytics API.